**Has anyone attested to this control?**

The security posture endpoint of the Claude Compliance API cannot fully answer that question, because it shows only some attestations. A person may have marked the control Failed (`control_failed`), marked an automatic control Completed, or attested to an information-only control; none of these ever appears. A person may also have accepted a risk on an automatic control whose check passes on that accepted value, and it stays out of view for as long as that holds. Each case yields `"attestation": null`. The place that also records these kinds of attestation is the Activity Feed.